To restore access to organization settings for a Claude Compliance API integration whose key carries only the retired `read:compliance_org_settings` scope, replace the key rather than trying to edit it. The replacement needs `read:compliance_org_data` chosen at creation, and the old key is deleted once the integration has switched over. Replacement is the only route because a Compliance Access Key's scopes cannot change after it exists.